The enterprise app deployment guide in the Zoom plugin (`partner-built/zoom-plugin` in Anthropic's knowledge-work-plugins repository) names two skills for this kind of work and gives them an order. First comes `zoom-general`, whose purpose is to understand Marketplace deployment and approval concepts. Second is `zoom-rest-api`, which the guide marks as optional. Its purpose is to automate admin tasks, with the qualification that this applies only where such automation is supported.